`model_map` works as both a translation table and a list of permitted models on a self-hosted Claude Managed Agents server with `inference.provider` set to `gateway`. Each key is a model ID that an agent can name, and each value is the ID that your model gateway expects. Quote every value.

```yaml
inference:
  gateway:
    model_map:
      claude-opus-5-6: "corp-claude-opus"
```

With only this entry, the server refuses `claude-sonnet-5` and any other model that isn't listed.